Slack Connect channels shared with another company are cut off from inherited access in Claude Tag. Credentials that come down from the workspace or from the **Slack** page don't reach such a channel, and members' personal connectors don't reach it either. Once Claude is turned on there, its connector credentials come from bundles attached directly to the channel and from bundles attached specifically for Slack Connect channels.